**Q: I'm new to the Anthropic Python SDK. Could someone show a minimal Messages API call that caches a chat as it grows, and how I see the result?**

Use automatic prompt caching, which takes one top-level `cache_control` argument. Here `messages` is your list of all user and assistant messages so far, and the model is Claude Opus 5.5:

```python
import anthropic

client = anthropic.Anthropic()

response = client.messages.create(
    model="claude-opus-5-5",
    max_tokens=4096,
    cache_control={"type": "ephemeral"},  # turns on automatic caching
    system="You are a helpful assistant that remembers our conversation.",
    messages=messages,
)
print(response.usage)
```

The printed `usage` field shows the cache token counts. Include `cache_control` in every request. On Claude Opus 5.5, both cache counts show 0 until the request reaches 512 tokens, counting the system prompt. Amazon Bedrock (`bedrock-runtime`) rejects the top-level field with a 400 error on models without automatic caching there.